**I'm the Owner and new to this. Where do I click before archiving our leaked beta MCP tunnel?**

*The tunnel's page in claude.ai says "This is a beta tunnel".*

Two tasks come ahead of the archive, and they happen on different screens.

Begin on the **Tunnels** page. Under **Tunnels API**, select **Manage keys** and revoke each Tunnels API key that is active, all of them and not just one you suspect.

Then open **Organization settings > Connectors** and remove each custom connector that points at the tunnel domain.

Archive the research preview tunnel only after both are finished. The archive can't be reversed. Afterward, contact your Anthropic account team.